**A thread called `anthropic.advisor` just showed up in my Claude Managed Agents session, with `workflow_run_id` set to `null`. I never named a thread that. What is it?**

That is an advisor consultation starting. The `session.thread_created` event fires for three reasons, and two details help you tell them apart:

1. An advisor consultation started: the thread name is `anthropic.advisor`.
2. A workflow run created the thread: `workflow_run_id` holds that run's id.
3. A subagent thread was spawned in a multiagent session.

On any thread that a workflow run did not create, `workflow_run_id` is `null`, which is why your advisor thread shows that value. A spawned subagent thread outside a workflow run has `null` there too, so check the thread name as well.